People outside a company may use a product that the company built on Claude, and the company can still apply for the beta Enterprise Frontier Safeguards (EFS) program. What needs settling is how those users interact with the model. If they write prompts and receive open-ended responses, Anthropic classifies the product as a promptable offering.